The owner of a three-person research shop is weighing an AI tool for her team and wants to know what its makers hope to take off her analysts' desks and what they mean to leave there. Jason Deniega, Product Manager at Quillit, the Claude-powered qualitative research product developed by Civicom, stated the intent in Anthropic's case study: "Our vision is to simplify and accelerate research: to eliminate the time-consuming parts, so our clients can focus on finding nuances in their data." By his account, Quillit targets the slow work that surrounds interviews and focus groups, and the search for nuance in the data remains the client's focus.